Background MCP tasks, the Claude feature that lets an MCP tool call start a long-running task in the background, do not work everywhere for now. The Claude changelog says that the places where they don't work include project threads, incognito chats, and Claude Code's cloud scheduled tasks. Those three are named as examples of "some places", so the list may not be complete.